`$.mcp.call`, `$.tool.call`, `$.agent.spawn` and `$.ui.ask` are calls that a Claude Code mod (a plugin built on a hooks module) can make. Under `hipaa-default`, the mod for organizations under HIPAA, they pass as the organization's own when managed settings seated the calling mod in `prepend` or `append`, or when its delivered copy proves, as it made the call. Neither a seat from a person's own settings nor a `requiredByOrganization` mark alone counts. A call that a hook rewrote is refused, and so is one that a script or a `Monitor` watch makes for the mod.